Moving the tables of a PDF into one Excel file, `extracted_tables.xlsx`, can be done like this:

```python
import pdfplumber
import pandas as pd

with pdfplumber.open("document.pdf") as pdf:
    all_tables = []
    for page in pdf.pages:
        tables = page.extract_tables()
        for table in tables:
            if table:
                df = pd.DataFrame(table[1:], columns=table[0])
                all_tables.append(df)

if all_tables:
    combined_df = pd.concat(all_tables, ignore_index=True)
    combined_df.to_excel("extracted_tables.xlsx", index=False)
```

The check `if table:` skips empty tables, `table[0]` supplies the column names, and `if all_tables:` means the concatenation and export run only when something was found. This pairing of pdfplumber and pandas comes from `skills/pdf/SKILL.md`, the `pdf` skill in Anthropic's anthropics/skills repository.